A father's nine-year-old keeps asking for help putting up a lighthouse on the coast of their shared Minecraft world, and neither of them knows where to begin. House Blueprints for Minecraft, a plugin listed in the Claude marketplace on claude.com, is built for this kind of request. He tells Claude what they want to build, whether a lighthouse, a cottage or a castle, and gets a plan to build it from. The plugin's page has an "Add to Claude" button. Before adding it, he wonders whether it comes from the game's makers. It does not. The listing says in capitals: "NOT AN OFFICIAL MINECRAFT PRODUCT. NOT APPROVED BY OR ASSOCIATED WITH MOJANG OR MICROSOFT."